**Why an MCP App view has no expand button**

When Claude shows no expand button above an MCP App view and doesn't move the view out of the conversation on its own, one cause lies in the modes that the view's script declared. A view is a rendered instance of the app's UI. Both effects follow from an `availableDisplayModes` list, given to the MCP Apps SDK `App` constructor, that is empty or omits `fullscreen`. Leaving the list out entirely is a separate case, in which Claude assumes support for `inline` and `fullscreen` alike.

```ts
{ availableDisplayModes: [] }
```